`/autocompact 1M` tells Claude Code to use the full 1M context window on the model you're currently running, instead of the default `auto` window of 400K that current native 1M models such as Opus 4.7 and later get.

```text
/autocompact 1M
```

On your own machine, Claude Code saves the size for later sessions on that model version. With the window at 1M, compaction runs at about 967K tokens.